In the Claude SDKs, the Tool Runner (beta) produces tool schemas automatically, so the developer does not write the raw JSON Schema for a tool's inputs. What it reads depends on the language:

- Python: function signatures
- TypeScript: Zod schemas
- Java: annotated classes
- Go: `jsonschema` struct tags
- Ruby: `BaseTool` subclasses

PHP differs, because its `BetaRunnableTool` relies on a hand-written schema.